# Decision guide: where a change belongs in the oncall-kit

Anthropic's oncall-kit is an unmaintained reference implementation for Claude-assisted on-call work. It separates routines, which are standing instructions pasted into a channel, from skills (markdown files that each describe one job) and `ONCALL.md`. The cases below follow `templates/routines.md`.

**You want work to run at another time or place.** Edit the routine. Routines are thin on purpose and decide only when and where.

**You want a different threshold or format.** Open a PR to the repo. The skills and `ONCALL.md` decide how work is done, and a threshold or format is policy that stays out of routines.

**You are adding a routine from the template.** Take the text that Phase 4 of oncall-setup filled in with your channel names, cadences and `STACK.md` bindings (the map from capabilities to your connected tools), and have a person paste it. The kit installs no standing work that the channel hasn't seen.

**A new service has no alerts.** Don't create a routine, since detection is always deterministic. Ask once, before or at launch:

```
@Claude {{service}} launches soon and has no alerts. Propose conservative
starter rules — borrow thresholds from our closest existing service's
mined values plus standard defaults — paste-ready for {{alerting tool}},
for a human to install before launch.
```

A human installs the rules. From the first real incident on, triage's "would a rule have caught this earlier?" and the alert-coverage report tune them.

**You need a record of what is installed.** Paste routine 4, the registry, once. It asks Claude to keep a "Standing work in this channel" canvas or pinned note with each routine's name, schedule, one-line purpose, live/shadow status and last-changed date, updated whenever a routine is created, edited, promoted from shadow or disabled.